The laboratory tests that Anthropic's clinical-trial-protocol skill specifies for protocol Section 8.2, Safety and Other Assessments, center on two panels. Hematology is a complete blood count (CBC) with differential, for which fasting is not required. Chemistry is a comprehensive metabolic panel, with creatinine clearance calculated by the Cockcroft-Gault equation. Coagulation tests (PT/INR, aPTT) and urinalysis appear only if relevant to the study. Disease-specific labs are also listed, and local lab normal ranges serve as the reference ranges.